`ListVaults`, `CreateVault` and `GetVault` differ in reach on Claude Platform on AWS, where AWS IAM actions control access to Claude Managed Agents vaults. The first two authorize one route apiece, and the third authorizes three:

| IAM action | Routes |
| --- | --- |
| `ListVaults` | `GET /v1/vaults` |
| `CreateVault` | `POST /v1/vaults` |
| `GetVault` | `GET /v1/vaults/{id}`, `GET /v1/vaults/{id}/credentials`, `GET /v1/vaults/{id}/credentials/{id}` |

CloudTrail classifies all vault calls as Management events, and vault credential calls receive the same type.